Looking things up in Apollo from Claude corresponds to a set of named tools. For people there is `apollo_search_people`, for organizations `apollo_search_organizations`, for contacts `apollo_search_contacts`, and for sequences `apollo_search_sequences`. Job postings have their own tool, `apollo_get_job_postings`. These five search and lookup tools are listed for the Apollo.io connector in the Claude marketplace.